A backend developer has spent three evenings migrating a billing service with Claude Code. Each time she opens a new session, she has to explain again which tables are done, why she rejected one approach, and what comes next. She wants that information to carry over on its own.

Baton, a plugin listed in the Claude marketplace, addresses this gap. Its listing describes it as "Persistent memory for long-running work: tasks, decisions and next steps survive between Claude Code sessions." The three things it carries forward match her three complaints: the tasks themselves, the decisions made along the way, and the steps still to take. Baton does this by keeping each task as a folder with a logbook. She can get it from its marketplace page with the "Add to Claude" button and use it in Claude Code.